A Java class that uploads a file, mounts it in a Managed Agents session and later lists the session's files needs imports from more than one beta package. Despite the word "File" in its name, `BetaManagedAgentsFileResourceParams` is not grouped with the upload and list parameters in the Anthropic Java SDK. It is imported from `com.anthropic.models.beta.sessions`. `FileUploadParams` and `FileListParams` share the other package, `com.anthropic.models.beta.files`.

```java
// attach to a session
import com.anthropic.models.beta.sessions.BetaManagedAgentsFileResourceParams;

// upload and list
import com.anthropic.models.beta.files.FileUploadParams;
import com.anthropic.models.beta.files.FileListParams;
```